The version history of an agent in Claude Managed Agents (beta) supports two practices. If a change regresses the agent's behavior, the developer can roll back. If two variants need comparing, versions can be A/B tested side by side. Each update that changes the agent adds an immutable version to the same object, so both practices require reusing that object. Calling `agents.create()` fresh on every run makes neither possible.